**Two suggested ways to mark state handles in MCP**

To state formally that the output of `create_basket` feeds the input of `add_item`, a Model Context Protocol (MCP) server would need a way to declare state handles, the IDs that link such calls. A tool annotation could flag a result field as a handle, or a server's input and output schemas could point to common JSON Schema `$defs`. Both are only examples of what a later proposal might do. They are mentioned as future work in SEP-2567, created on 2026-03-11, which adopts neither of them.